**Q: As far as I can tell, the virtual speaker in the Zoom Video SDK for Linux only hands me one mixed track, so I can't get audio per person. True?**

Not true. `IZoomVideoSDKVirtualAudioSpeaker`, the interface for receiving audio without a physical device, has three callbacks. One delivers mixed audio, one delivers per-user audio together with the `IZoomVideoSDKUser*` it belongs to, and one delivers share audio. The headless example in the Zoom plugin's Video SDK guide implements all three:

```cpp
class MySpeaker : public IZoomVideoSDKVirtualAudioSpeaker {
    void onVirtualSpeakerMixedAudioReceived(AudioRawData* data) override {
        // Process or discard audio
    }

    void onVirtualSpeakerOneWayAudioReceived(AudioRawData* data, IZoomVideoSDKUser* user) override {
        // Per-user audio
    }

    void onVirtualSpeakerSharedAudioReceived(AudioRawData* data) override {
        // Share audio
    }
};
```